**Organization model restrictions in Claude Code**

An organization on a Claude Enterprise plan can decide centrally which models its members may run in Claude Code. An organization admin does this by disabling individual models in the claude.ai admin console. The feature is called organization model restrictions, and it needs Claude Code v2.1.187 or later.

The restriction does not travel through a settings file. When Claude Code authenticates, it receives the account's entitlements, and the restriction arrives with them. That channel is separate from `availableModels`, the allowlist of models that can be placed in settings. The client is also not the only check: when a session is created, the server enforces the same restriction on its own.

Because the restriction attaches to a person, it covers a member who signs in and a member who uses their own API key. Organization-scoped credentials, such as organization service keys, belong to no particular user, so the restriction does not apply to them.

Admins work at two levels:

- **Whole organization.** Disabling a model here takes it away from members. In Chat and Cowork, the setting for **Auto** can override that.
- **Custom role.** Role-level access gives different roles different models. Grants add up, so someone who holds several roles may use any model that at least one of those roles grants.

One family is exempt. Haiku models cannot be disabled and are always available, which guarantees each member at least one usable model.

A change to access reaches new requests within about a minute. The `/model` picker, the in-session list of selectable models, catches up later: it shows the change the next time a session starts.